An edit near the front of a Claude API request destroys more cached content than an edit near the end. Reword the system instructions of a travel assistant and its cached conversation is lost too, although no message was touched. Alter the name, description or parameters of one of its tools and nothing in the cache survives. The cause is the prompt caching hierarchy, which runs from `tools` to `system` to `messages` and passes invalidation from the changed level to all subsequent levels.